**`yield* next(e)` in a `turn.step` hook (Claude Code mods)**

`yield* next(e)` forwards the model's response as it streams and evaluates to the finished result. It is used in a Claude Code mod's `turn.step` hook, which is written as a JavaScript async generator (`async function*`) because the event streams. `turn.step` fires for each request to the model. This hook logs prompt cache reads and writes after every request and skips a result with no token counts.

```javascript
on('turn.step', async function* ($, e, next) {
  const result = yield* next(e)
  if (result.usage) {
    $.ui.log('cache read ' + result.usage.cache_read_input_tokens + ' · wrote ' + result.usage.cache_creation_input_tokens)
  }
  return result
})
```